**My client-side compactor summarizes old turns and keeps the last few verbatim. I assumed the thinking in those recent turns survives, since I didn't touch them. Why does Claude Opus 5.5 drop it?**

The turns are untouched, but what precedes them changed. Under preserved thinking, which Opus 5.5 has, each thinking block is checked against every message before it, and your summary replaced those messages. If you keep a verbatim tail on the client, strip the `thinking` and `redacted_thinking` blocks from the retained turns. Their text and tool calls stay.

Expect a recurring cost: a rolling keep-last-N scheme loses that thinking at every compaction. Where your model and platform support it, the on-demand compaction beta `compact-2026-09-04` offers an append-only form for keep-tail compaction that is worth measuring.